`/claude-api hillclimb`, `/claude-api cost-optimize` and `/claude-api latency-optimize` are three workflows for improving a Claude-powered app, and they start in different places. Hill-climbing begins from the eval's failures: run the eval, read the failing cases, change the code, run again. `/claude-api cost-optimize` begins from where the money goes, and `/claude-api latency-optimize` from where the time goes. When they follow a hill-climb, those two use its eval to confirm that quality has held.